**`x-claude-code-*` headers and the Claude apps gateway**

The `x-claude-code-*` headers, such as `x-claude-code-session-id`, are sent by Claude Code, but the Claude apps gateway doesn't pass them to any upstream. A proxy you run behind the gateway therefore never receives them. To group requests by developer, set `forward_user_identity: true` on the proxy's upstream entry in `gateway.yaml` (Claude Code v2.1.233 or later on the gateway) and use the headers it adds: `x-claude-gateway-user-id`, `x-claude-gateway-user-email`, and `x-litellm-end-user-id`. The two email headers appear only when the identity provider supplied an email.